**The new `sub` format in agent tokens**

After you upgrade self-hosted Claude Managed Agents from 0.17.0 or earlier, the `sub` claim of an agent token ends with this pattern:

```
/issuers/<tenant>/agent/<agent-id>
```

The `<tenant>` part is normally `default`. Matching on `agent_id` is the recommended approach for services that verify agent tokens, but if a rule must use `sub`, write it to match both the claim's current value and this new format.